In a pull request for a real-estate listing assistant, a constant named `REUSE_DISCOUNT` is set to 0.10 and applied to every model the app can route to. A reviewer asks whether one number is really enough.

It isn't. A prompt cache read, which reuses previously cached prompt content, is priced as a share of the model's base input price, and that share depends on the model:

- **2.5%:** Claude Fable 5.2, Claude Mythos 5.2, Claude Fable 5.1 and Claude Mythos 5.1
- **5%:** Claude Opus 5.6, Claude Opus 5.5, Claude Sonnet 5.6 and Claude Sonnet 5.5
- **10%:** the general rate for other models

With a $2 base input price, Claude Sonnet 5.6 reads come to $0.10 per million tokens. Claude Opus 5.6 ($4 base) and Claude Fable 5.2 ($8 base) both come to $0.20, and Claude Mythos 5.1 ($10 base) to $0.25. The constant should become a per-model lookup.